**Update hold, Live Artifacts and project coordinator settings in Claude Desktop**

The hold on auto-updates while Claude is in front takes an integer, written at JSON `autoUpdate.idleRestartHours` or as the MDM key `autoUpdaterIdleRestartHours`. Live Artifacts are allowed by a boolean at `artifacts.liveEnabled`, which MDM deployments name `liveArtifactsEnabled`. The project coordinator has its own boolean at `workspace.projectCoordinatorEnabled`, with the MDM name `projectCoordinatorEnabled`. Claude Desktop gained these settings in its 2026-12-08 release, v18.57950.1. Some computers got 18.57950.0 first, and that build lacked the project coordinator key.